**Does Claude Fable 5.2 share a rate limit with Claude Opus 5?**

*We're planning to cut production over from `claude-opus-5` to `claude-fable-5-2` on Friday. We have plenty of headroom today, and our tier isn't changing, so capacity should be the same, right?*

Don't count on that headroom. Claude Fable 5.2 has its own rate limit, separate from the one for Claude Opus 5, and its token limits are lower at each tier. Staying in the same tier does not give you the same token allowance on the new model.

Look up your Claude Fable 5.2 rate limits before you move production traffic, and compare them with the token volume you currently send to Claude Opus 5.